# Post-incident review: a rough first change to our sandboxes chart

*An illustrative review for self-hosted Claude Managed Agents on Kubernetes, where each session gets a sandbox pod configured by `cma-values.yaml`.*

**What happened.** A team installed the sandboxes with `egress.mode: closed`, the default. Agents soon failed at `pip install`. The team tried to change the mode, but `helm upgrade` was refused. After that was fixed, the change stopped existing sandboxes from working. Later, during a registry outage, no new sandbox started.

**Finding 1: the mode did not fit the work.** A `closed` sandbox reaches your servers and the dispatcher (which gives sessions their pods) and has no DNS server. Package installs and `curl` to a website fail there. The mode is meant for commands that need no network.

**Finding 2: `release` was missing.** Both Helm charts refuse `helm upgrade` without it. The line should have been copied from `cma-server-values.yaml`:

```yaml
release: 1.2.3
```

**Finding 3: the switch came too late.** Moving to or from `closed` or `gateway` leaves existing sandboxes unusable, and replacing them deletes their `/workspace` files. The mode should be chosen before real sessions run. Had the team started on `gateway`, it would have run the last `helm` command of the gateway's steps with `install` in place of `upgrade`.

**Finding 4: startup depends on the registry.** By default, sandboxes can't start while the registry is down. Setting `image.pullPolicy` to `IfNotPresent` lets them use images already on the nodes.

**Action.** The team adopted `IfNotPresent` together with a rule to never reuse a tag, since nodes would otherwise keep running the old image.